Fewer cache read tokens than expected can appear on a Claude API request even though part of its prompt matched a stored entry. Consider a match at token 3,000 on an entry cached for 5 minutes, followed by a 1-hour `cache_control` block at token 8,000 that misses. The match is disregarded, so with no other hits all 8,000 tokens are billed as 1-hour cache writes. In Claude's mixed-TTL prompt cache billing, such a 5-minute hit doesn't count toward position `A`, the last cache hit.